**Am I right that one of the courses in Anthropic's GitHub courses repo is devoted to getting Claude working with tools?**

That's correct. The course is called "Tool use," and it is the fifth of the five courses in the anthropics/courses repository. According to the README, it "teaches everything you need to know to implement tool use successfully in your workflows with Claude." Because it is fifth, it closes Anthropic's suggested sequence. The four courses listed ahead of it are Anthropic API fundamentals, Prompt engineering interactive tutorial, Real world prompting, and Prompt evaluations.